**`fallbacks` is an ordered list**

The `fallbacks` list in server-side fallback (beta, Claude Messages API) is processed from first entry to last. In this Python SDK call, a refusal from `claude-opus-5-5` leads to `claude-opus-5`, and `claude-opus-4-8` follows only if no answer has come yet.

```python
response = client.beta.messages.create(
    model="claude-opus-5-5",
    max_tokens=1024,
    fallbacks=[
        {"model": "claude-opus-5"},
        {"model": "claude-opus-4-8"},
    ],
    messages=[{"role": "user", "content": "How do I prevent buffer overflows in C?"}],
    betas=["server-side-fallback-2026-07-01"],
)
```

The API stops at the first model that answers. An entry may also change settings such as `max_tokens` for its own attempt.